A PNG chart that Claude draws in the code execution sandbox arrives already signed when you download it through the Files API on the Claude API. The same holds for other supported image formats and for supported video and audio files. No request changes and no new response handling are needed for this to happen. The signature takes the form of C2PA Content Credentials, a cryptographically signed manifest stored in the file's metadata.